**Q: I graduated in the spring and I'm studying for the bar. Am I right that the law-student plugin will treat me differently from someone who's still a 2L?**

Yes. The cold-start interview of the law-student plugin, from Anthropic's claude-for-legal repository, asks you to pick one of three roles: a currently enrolled law student (1L, 2L, 3L or LLM), a recent graduate studying for the bar, or someone else learning legal material for a non-academic reason such as self-study, a career change or adjacent-field work. That choice feeds the framing of every skill in the plugin. Bar-prep users go straight into drilling, while enrolled students get study planning first. Role also determines who sees the honor-code reminder: students and recent graduates both get it, once.